# The last fifteen lines of a trash-pickup lookup bot

A neighborhood app wants Claude to read collection days from a city website. The Python driver class and the address check are written, and what remains is the code that starts everything.

The tool runner in Anthropic's Python SDK runs the agentic loop with a browser toolset driver (beta). Below, `MyBrowser` subclasses `BetaAbstractBrowserToolset20260801`, `backend` is your browser wrapper, and `url_policy` refuses addresses that the task doesn't need:

```python
client = Anthropic()
with MyBrowser(backend, url_policy=url_policy) as browser:
    runner = client.beta.messages.tool_runner(
        model="claude-opus-5-6",
        max_tokens=1024,
        tools=[browser],
        messages=[{"role": "user", "content": "Open example.com and tell me the page heading."}],
        stream=True,
        run_tools_eagerly=True,
    )
    for stream in runner:
        print(stream.get_final_message())
```

Each item from the runner is a stream, and `get_final_message()` gives its message. `run_tools_eagerly=True` lets a call start before the response ends. TypeScript iterates with `for await`, reads `await stream.finalMessage()`, and calls `await browser.close()` in `finally`.